**Investigating insider risk and malicious behavior involving Claude**

For insider risk investigations that draw on claude.ai chats plus Claude Code, Cowork and remote Cowork sessions, with read-only and privacy-preserving access, the matching Claude Compliance API integration is Above Security. When the goal is spotting and investigating malicious behavior by lining up Claude activity against the wider environment, for machine-speed detection and response, the integration described for that job is Artemis Security.